**Claude Desktop updates and running SSH tasks**

A Claude Desktop update can cut you off from a task in an SSH session, the kind of session that runs Claude Code on a remote machine such as a dev box or cloud VM. Desktop can't always reconnect to a task that was running at the time it updated. Install any update to Desktop first, and only then start a long task on the remote machine.